Appwrite is a plugin listed in the Claude plugin marketplace on claude.com. It supplies Appwrite tools for Claude Code, and its listing groups those tools into three kinds: SDK skills, Appwrite MCP servers, and deployment commands. One of the MCP servers is named specifically in the listing's summary line, which calls it the hosted Appwrite MCP server.